A developer who remembers hearing in June about a credit for the Claude Agent SDK can't get that credit, because it isn't available. Agent SDK usage can still be paid for with a separate offer that also covers the Claude API and Claude Managed Agents, and that is claimed into a Claude Console organization. That offer is the monthly API credits included with Max, Ultra, and Team plans.